**Q: While debugging prompts I'd like content recorded in the OpenTelemetry spans from the Anthropic Python SDK. I put `content_mode` at the top level of the `open_telemetry` dict. Did I get that right?**

Close, but it belongs one level deeper. `content_mode` goes inside a nested `traces` dict, and the value that makes the SDK record content in its spans is the string `"content"`. The `tracer_provider` key stays at the top level, next to `traces`:

```python
from anthropic import Anthropic

client = Anthropic(
    open_telemetry={"tracer_provider": provider, "traces": {"content_mode": "content"}}
)
```

In this snippet `provider` is the OpenTelemetry `TracerProvider` you want this client to use. The full path to the setting is `open_telemetry`, then `traces`, then `content_mode`.